**Identifying a channel plugin in managed settings**

To approve a channel plugin for Claude Code, a Team, Enterprise, or Console admin states both what the plugin is called and which marketplace supplies it. Discord from the official marketplace is written `{ "marketplace": "claude-plugins-official", "plugin": "discord" }`, and a company's own alert channel could be `{ "marketplace": "acme-corp-plugins", "plugin": "internal-alerts" }`. Channels are research preview MCP servers that push events into a session. Objects of this shape go, alongside `"channelsEnabled": true`, into the array named `allowedChannelPlugins`.